A wrong pay rate in writing is "a conversation nobody wants to have twice," and an offer letter is a commitment, so no offer should go out until the business owner has confirmed its numbers. The owner also signs off on the exact document and on who receives it. After that, the letter is routed for signature if DocuSign is connected; if it is not, the owner sends the DOCX and PDF that Claude produces. Anthropic's Small Business plugin sets these rules in the onboarding reference of its hiring-screener skill.